**Q: Am I right that the Claude Agent SDK shares its foundation with Claude Code? And did that matter for Bolt?**

Yes on both counts. The Claude Agent SDK is a collection of tools that helps developers build agents on top of Claude Code, and it is built on the same harness that powers Claude Code. For StackBlitz, the maker of Bolt, this meant inheriting Claude Code's underlying capabilities without matching the investment behind them. Dominic Elm, Founding Engineer at StackBlitz, described the difference in scale in Anthropic's Bolt case study: "We have a couple people, but it's probably still nowhere near the people that are working on Claude Code." Claude Code's established user base was also part of the appeal for the team.